The instructor of a coding bootcamp wants students working with Sonnet and Haiku only. So far her method is a pinned chat message asking them not to choose anything else.

Claude Code's `availableModels` setting restricts which models users can select for the main session, subagents, skills and the advisor. It takes an array of model aliases or IDs, and it is unset by default, so every model is available:

```json
{
  "availableModels": ["sonnet", "haiku"]
}
```

Any settings file accepts the key, and managed settings are where an organization enforces it. One gap remains: with the default prefix matching, the Default option can still resolve to a model outside the list. To restrict the Default option as well, she uses the separate `enforceAvailableModels` setting.